**Worked example: replacing a compromised MCP tunnel on Docker Compose**

An engineer runs a Claude Enterprise MCP tunnel stack with Docker Compose. The `data/` directory, which can hold the private key of the certificate authority (CA), was possibly exposed. The Owner has archived the tunnel, and the stack is down. The tunnel's banner never said "This is a beta tunnel," so the engineer can keep the deployment directory and chooses to do so.

First she deals with what can still run. On Docker Compose that is the daily renewal, which must be removed unless the directory is reused. She is reusing it, so the renewal stays.

Next she deletes the stored credentials so that the new install cannot pick up the old CA. She confirms that the path belongs to this install and spells it out in full, which protects other directories that are also named `data`:

```bash
sudo rm -r /path/to/mcp-tunnel/data
```

The Owner then creates the new tunnel. Before installing, the engineer edits `.env` and sets `TUNNEL_ID` and `TUNNEL_DOMAIN` to the new tunnel's ID and domain. The Docker Compose setup normally has commands that prepare the deployment directory. For a reused directory she skips them and runs this command in the directory:

```bash
sudo install -d -m 0700 -o 65532 -g 65532 data
```

She completes the Docker Compose setup with new tokens and a new CA, and the connectors are added again. Had the host itself been under suspicion, she would have rebuilt or replaced it before setting up the new tunnel.